**Data retention**, a per-workspace page in the Claude Console, offers these ways to take a workspace off a customer-owned bucket in Enterprise Frontier Safeguards (EFS, in beta):

- Pick a different bucket under **Sealed Safety Data storage**, after talking to your Anthropic account team.
- Choose the **Anthropic managed** card.
- Choose the **Legacy ZDR** (Legacy Zero Data Retention) card, if the page lists it.

Before you save, look at **Safety Case and Transcript storage**, and change it as well if the old bucket still appears there. Repeat this for every workspace that uses the bucket.